**Zoom Video SDK: what order do the setup calls go in?**

The Video SDK runbook in the Zoom plugin of Anthropic's `knowledge-work-plugins` repository gives five steps as the required order:

```
1. createClient()
2. init()
3. join()
4. getMediaStream()
5. startAudio() / startVideo()
```

You create the client, initialize it, join the session, and only then fetch the media stream and start audio or video. The runbook warns that calling stream APIs before `join()` causes silent failures, so a misplaced `getMediaStream()` may give you nothing obvious to go on. Checking this order is one of its preflight steps before deep debugging.